High, Medium, Low, or Unable to Determine: one of these four confidence labels is meant to accompany every research answer about a customer question, and Claude is told to state the label openly each time. The rule comes from the `/customer-research` skill in the customer-support plugin that Anthropic publishes in its knowledge-work-plugins repository, a skill that synthesizes findings from several sources with attribution.